**Q: Any numbers on caching and adoption for Bolt's design system feature?**

Anthropic's case study on Bolt gives one figure for each. StackBlitz, which builds Bolt, reported roughly 90% cache efficiency on the Claude Agent SDK. The case study says this reduces inference costs across high-traffic workflows and keeps them manageable across long-running ones, such as the design system agent's autonomous runs that average around 53 minutes. On adoption, more than 10,000 users had already uploaded their own design systems to Bolt when the case study was written. The cache figure describes StackBlitz's own results with Bolt.